**Checking my understanding: the Vanta connector for Claude lists tools for risk scenarios and for third-party or vendor work. Correct?**

Correct. Among the tools on the Vanta connector plugin's page in the Claude marketplace, three deal with risk and third parties. `createRiskScenarios` is the one for risk scenarios, `createTPRMVendorCustomFields` concerns custom fields for vendors, and `createThirdPartyTicket` concerns third-party tickets. They sit alongside the plugin's other listed tools, such as those for policies, controls and privacy assessments.

Being listed doesn't guarantee that you can use them. The set of tools a person can reach through the plugin depends on which features the connected organization has enabled in Vanta and on that person's permissions.